**Decision Guide: Controlling What Claude Remembers in the Claude App**

The Claude app's memory feature retains a user's projects and preferences between chats. The questions below point to the control that fits each situation.

**Are you on a Pro or Max plan?** Anthropic announced on October 23, 2025 that memory was rolling out to these plans, with the same features that Team and Enterprise users have: a separate memory for each project, the ability to view and edit memories, and Incognito chat. According to an editor's note on that announcement, mentions of Max from before October 30, 2026 cover what are now the Max and Ultra plans.

**Do you want to change what Claude already remembers?** Use the memory summary, which gathers every memory in one place. It is visible in settings and can be updated at any time through a chat with Claude. Telling Claude what to focus on or ignore changes which memories it references.

**Do you want one conversation kept out of memory?** Use Incognito chat, which Anthropic introduced alongside memory on September 11, 2025 and made available to all Claude users. An Incognito chat does not save to memory and does not appear in conversation history.

**Do you want a fresh start without disturbing existing context?** Incognito chat also fits this case, because it does not draw on memory and leaves your regular memory and history untouched. Anthropic suggests it for sensitive brainstorming and confidential strategy discussions as well. If you use memory on a Team or Enterprise plan, your standard data retention settings apply to these chats.